A paralegal at a retail chain has just finished answering preparation questions for a letter to a landlord. She wants to know where her answers went and what to type next.

The demand-intake skill, from the litigation-legal plugin in Anthropic's claude-for-legal repository, settles both at the end of its run. It generates a slug, a short identifier, from the title, the counterparty and the year-month. It then writes the intake to a folder named after that slug:

```
~/.claude/plugins/config/claude-for-legal/litigation-legal/demand-letters/[slug]/intake.md
```

Finally it confirms with the user: "Intake saved. Run `/litigation-legal:demand-draft [slug]` when ready."

She keeps the slug, because the drafting command takes it as its argument. The demand-draft skill reads the saved `intake.md`, and she starts it when she is ready to move on to the letter.